**Q: Was Claude mainly an engineering tool at Power Digital?**

It started with a small engineering group, but it had spread well beyond that. Anthropic's September 23, 2026 article on Claude Marketplace reported that usage at the marketing agency Power Digital had grown from about 12 engineers in January to more than 800 people by the time of publication. The article said Claude ran across the company, from client deliverables and finance operations to the models built into Power Digital's own products. So the work covered client-facing output, internal business operations and product features.